An engineer at a chemistry-equipment supplier is upgrading a troubleshooting assistant from Claude Opus 4.5 to Claude Opus 5.5 on the Claude API. He begins writing his own checklist by trial and error, changing the model ID and noting whatever behaves differently.

A starting list already exists. Claude Opus 4.5 (`claude-opus-4-5-20251101`) was deprecated on November 23, 2026, and the Claude Opus 5.6 migration guide lists what to change when leaving it. Most of those changes also apply to a move to Claude Opus 5.5 (`claude-opus-5-5`), though not all of them do.

He can work through the Claude Opus 5.6 guide, then read "What's new in Claude Opus 5.6" to see how the two models differ, instead of assuming every item carries over. Testing should finish well before January 22, 2027, the retirement date announced for the Claude API.